# Questions and answers: who needs access to a CMEK key

These answers cover access to a customer-managed encryption key (CMEK) used with Claude, for keys in AWS KMS and Google Cloud KMS.

**I granted Anthropic's role access through IAM. Why does verification on AWS KMS fail?**
The access has to be in the key policy itself. See what the policy contains with this command:

```bash
aws kms get-key-policy --region <REGION> --key-id <KEY_ARN> --policy-name default
```

**Do I need permissions of my own to attach a key on Claude Platform on AWS?**
Yes. The principal you're signed in as needs three actions on the key: `kms:DescribeKey`, `kms:Encrypt` and `kms:Decrypt`.

**Can that key be in another account or region?**
No. Claude Platform on AWS requires a single-Region key that is enabled and sits in the same AWS account and the same region as the workspace.

**How do I check the grant on Google Cloud KMS?**
Anthropic's access there is a grant to its service account. Print it with:

```bash
gcloud kms keys get-iam-policy <your-key-name> \
  --project=<your-project-id> \
  --location=<region> \
  --keyring=<your-keyring-name>
```

**What can block that grant?**
The domain restricted sharing organization policy blocks it. Add an exception.

**The Google Cloud grant is in place. What else fails verification?**
Two properties of the key can. The key needs the organization label, holding your Anthropic organization ID written in lowercase. Its primary version must also be enabled, so a version that has been disabled or destroyed fails.